After each online lecture, a university teaching assistant wants a script to gather who attended, how the class answered the polls and which questions students typed in. He wonders whether data about finished calls sits behind some separate permission.

According to the classic OAuth scopes reference in the Zoom plugin for Claude (anthropics/knowledge-work-plugins), Zoom's past-meeting APIs are associated with the ordinary meeting read scopes, `meeting:read` and `meeting:read:admin`. A scope is the permission that an app asks for. Five APIs apply: Get past meeting details, Get past meeting participants, List past meeting instances, List past meeting's poll results and List past meetings' Q&A. For his script, the participant, poll-result and Q&A calls answer the three questions. When the lectures are his own meetings, `meeting:read` ("View your meetings") is the match; `meeting:read:admin` is the scope described as "View all user meetings".